Someone who wants Claude to work with their team's feedback, feature plans and specs first depends on a workspace admin, who has to turn on MCP access. After that step, Claude's view matches the user's own: "Claude sees only what you can see in Productboard." Both conditions are stated in the Claude marketplace listing for the Productboard connector.